FDA-Clinical-Protocol-Template.md, in the clinical-trial-protocol skill of Anthropic's anthropics/healthcare repository, extends "unexpected" to some events that reference documents do mention. The term covers adverse events or suspected adverse reactions that the Investigator's Brochure (IB), package insert or device labeling describes as occurring with a class of drugs or other medical products, or as anticipated from the study intervention's pharmacological properties or other characteristics, but does not specifically mention as occurring with the particular study intervention under investigation.